Connecting to DataHub through the DataHub Skills plugin for Claude involves several setup jobs: establishing the connection itself, installing the CLI (command-line interface), and configuring both authentication and default scopes. The plugin, found in the Claude marketplace, gathers all of these under one slash command:

```
/catalog-setup
```